Every month a hotel chain adds new abilities to its concierge assistant: spa bookings in spring, shuttle requests in summer, minibar restocking after that. The team's evaluation set shows the share of correct tool choices sliding with each release, and the roadmap lists dozens more tools.

Each of these observations is by itself a reason to adopt the tool search tool on Claude Platform. It is the right choice when a tool library keeps growing over time, and also when tool selection accuracy drops as tools are added. Claude searches the catalog and loads a small, relevant set, so it is no longer choosing among every definition at once. The feature is available on every model through the Messages API.

The team adds the search tool, leaves it non-deferred, and ships each new tool in deferred form:

```json
{
  "name": "request_shuttle",
  "description": "Request an airport shuttle for a guest",
  "input_schema": { "type": "object" },
  "defer_loading": true
}
```